# Updating a resource attached to a Managed Agents session

In the Managed Agents beta of the Claude API, an agent session can have resources attached to it. The Update Session Resource endpoint changes one of those resources, and its route is:

```
POST /v1/sessions/{session_id}/resources/{resource_id}
```

The path carries two identifiers, both strings. The first, `session_id`, names the agent session. The second, `resource_id`, picks out one resource inside that session. A call therefore addresses a single resource of a single session.

The name of the endpoint is broad, but its purpose is narrow. It performs token rotation, which means replacing the authorization token that a resource holds with a new one. The caller supplies the replacement in a field named `authorization_token`. At present, rotation is supported for one kind of resource only: those whose type is `github_repository`.

The endpoint lists three object types as possible return values:

- `BetaManagedAgentsGitHubRepositoryResource`
- `BetaManagedAgentsFileResource`
- `BetaManagedAgentsMemoryStoreResource`

The third of these describes a memory store attached to an agent session. The presence of the file and memory store types in this list should not be read as a sign that those resources can be rotated. The list describes what the return value is declared to be, while the rule about which resources accept a new token is separate and currently admits only `github_repository`.

A developer whose agent session has a GitHub repository attached, and who has a new token for that repository, uses this beta endpoint to hand the new token to the existing resource.